The `cold-start-interview` skill in Anthropic's ai-governance-legal plugin (claude-for-legal repository) has a branch for solo practitioners and small firms without a hierarchy. It tells Claude to skip or reframe escalation-chain questions for them. In place of "who approves above your threshold," Claude is to ask "when do you call in outside counsel or a colleague for a second opinion." Escalation maps to "consult," not "route for approval." The `## Governance team and escalation` section of the practice profile, the configuration file the interview writes, should be built around consultation triggers and not internal approval levels.